**Q: I heard the initiating-coverage skill sorts risks into categories instead of giving one flat list, with company-specific risks getting the most entries. True?**

That's right. Task 5 (Report Assembly) of the initiating-coverage skill, in the equity-research plugin of Anthropic's anthropics/financial-services repository, specifies a Risk Assessment of 600-900 words covering 8-12 identified risks, organized into four categories:

- Company-specific risks: 4-6
- Industry/market risks: 3-4
- Financial risks: 2-3
- Macroeconomic risks: 2-3

Company-specific risks have the highest range of the four. Each risk, whatever its category, gets a description of 50-100 words.